A platform administrator, Hana, rolls out a policy check to many engineers' laptops. The script relies on jq, and she suspects that some machines don't have it. Her worry is an edit that goes unexamined without anyone knowing.

Claude Academy's example Claude Code hook, `api-policy.sh`, handles this case. A hook is a command that runs on matching actions, and this one runs after each edit and uses jq to read the edited file's path. If jq is missing or fails, the script prints a message to stderr and exits with code 2:

```bash
file=$(jq -er '.tool_input.file_path') || {
  echo "API policy hook: jq is missing or failed, so this edit was not checked." >&2
  exit 2
}
```

Exit code 2 puts that message in front of Claude, so Claude is told that the edit went unchecked. The edit itself stays in place, because a hook that runs after an edit cannot undo it.